**Q: I've always read refusal fields straight off `stop_details` in the beta types of the Anthropic TypeScript SDK. Is that still safe?**

Not from version 1.25.0 onward. That release, dated 2026-12-22, turned `stop_details` in the beta types into a union, which is a type that can take one of several shapes. A `stop_details` value is therefore no longer guaranteed to describe a refusal, and your code must check its type first and read the refusal's fields only after that check.

The change came with the SDK's support for resumption and server timeouts. Version 1.25.0 also added `schema_enforcement_failed` to the beta `stop_details` types, so account for that case too when you rewrite the check.